**Catching incomplete tool rules at launch**

An entry that doesn't look like a complete rule now gets flagged as soon as Claude Code starts, which lets the person who supplied it see the problem at the beginning of the session. The startup warning applies to values given to three options: `--tools`, `--allowedTools` and `--disallowedTools`. Anthropic added it in Claude Code 2.1.326.